In a Claude Messages API request, `thinking.type` is the switch for turning off thinking, the reasoning that Claude does before answering. Two values switch it off: `"disabled"` and `"between_tools"`. They are not interchangeable options on one model. Each model accepts one of them or accepts neither, so the correct value follows from the model being called. Claude Haiku 5.5 takes `"disabled"` and Claude Sonnet 5.5 takes `"between_tools"`, each at `high` effort or lower.